A brewery group's internal recipe-costing helper is about to receive its first calls, and the developer wants a record to exist for each one from the very start. The workspace runs Enterprise Frontier Safeguards (EFS, in beta) on Claude Models on Google Cloud (Anthropic managed), so the setting to look at is the Compliance API.

Open the Claude Console's Compliance page at platform.claude.com/data-controls/compliance, in a separate tab if workspace setup is still in progress, and find the **Compliance API** toggle. Confirm that it's on before any request goes to the workspace, and keep it on afterward. Order matters here: a request sent while the Compliance API is off might have no Transcript, and switching the toggle on later doesn't guarantee that one will appear for it.